Counting how much code each team writes has stopped telling a vice president of engineering anything useful, since agents can produce text in bulk. She also worries that more speed will bring more defects, and she wants to know how a large company handles both questions.

Two Salesforce leaders address them on Office Hours with Boris Cherny, a claude.com series of conversations with technical leaders. President and CTO Muralidhar Krishnaprasad and Distinguished Architect Richard Pack explain three things in their episode. The first is how thousands of Salesforce engineers now run teams of agents with Claude Code. The second is why Salesforce scores "effective output" over lines of code. The third is how guardrails let them ship faster with fewer bugs. The second and third topics match her two concerns directly.